By default, Code sessions in Claude Desktop summarize their conversation near 400K tokens on current models with a native 1M window. An administrator running an LLM gateway can open up all 1M tokens through Claude Code managed settings, with one caution: newly created managed settings can replace the Claude Desktop policy, sandbox included, so the "Add a key to Claude Code managed settings" steps have to be followed. What gets added, per device and per model version, is a `modelSettings` entry.